N26 chose Claude for two capabilities: advanced reasoning and multimodal ability. Anthropic's customer story says these proved essential for the sophisticated decision-making that financial processes require. Access mattered as well. Because Claude was available through AWS Bedrock in Europe, N26 got the regulatory compliance, security and scalability that it needed as a fully licensed bank.